**Haiku, Sonnet or Opus as the grader for a Claude app eval? And does the answer change if it compares two outputs instead of scoring one?**

The same three options apply to both styles of judge, whether pairwise (picking the better of two outputs) or pointwise (scoring one output against a rubric). Choose by cost and by how subtle your criteria are:

- `claude-haiku-5-5` is cheap and fast enough to run on every pull request.
- `claude-sonnet-5-6` is the balanced middle option.
- `claude-opus-5-6` is worth its cost when the quality criteria are nuanced enough that a weaker judge would miss the point.

Whichever you pick, avoid using the exact model that the eval is testing as its own judge.